A platform team lead keeps a hand-made spreadsheet tracking which MCP SDK versions support the upcoming Model Context Protocol specification, filling it in by reading each repository's issues.

Under SEP-3398, an MCP process proposal accepted 2026-10-14, a public version of that overview exists as part of the release process. The release managers, the primary and secondary who coordinate each release cycle, maintain a public SDK readiness summary. It lists SDK versions, conformance results, gaps, owners, and expected resolution dates. The information comes from the SDK maintainers, who give the release managers their conformance results and outstanding blockers. The team lead can look there to see what an SDK still lacks, who owns the gap, and when a fix is expected. The summary is also among the materials published on release day.